`inline-tools-2026-09-15` is the Claude API beta under which a tool's definition can change mid-conversation while keeping its name and without breaking preserved thinking. With the beta, the harness appends a `tool_addition` block that carries the new definition instead of editing the `tools` array. Without it, no append-only form expresses a same-name change, and a new tool name is the only way to offer changed text. Editing the definition in place causes the `tool_schema_changed` prefix break, in which earlier `thinking` blocks fail verification.